**Q: My understanding is that an invalidity chart from `/claim-chart` is a starting draft and doesn't by itself carry our burden of proof. Correct?**

Correct. The `/claim-chart` skill in Anthropic's claude-for-legal `litigation-legal` plugin states that it does not meet the clear-and-convincing burden for patent invalidity. It says the same about the preponderance standard at trial. What it produces is "a prima facie draft for attorney review." An invalidity chart, run with the `--patent` and `--invalidity` flags, maps the parsed claim elements against prior art with a pin cite in each cell. The skill's closing readout reminds the user that every cell is a lead and that the chart is a draft, not a contention, brief or order of proof.